While cleaning up the secrets store for a podcast transcription service, an engineer finds a value that begins with `sk-ant-admin`. He wants to create a fresh one for a key-audit script, but his role in the Claude Console organization is `developer`.

That prefix marks a Console Admin API key, one of the credentials accepted by the Admin API, which manages an organization's members, workspaces, invites, and API keys from code. Only organization members with the admin role can provision one. His `developer` role lets him use the playground and manage API keys, but an admin has to provision this kind.

Once the key exists, the script sends it in either the `x-api-key` header or the `authorization: Bearer` header. With the Python SDK, he sets `ANTHROPIC_API_KEY` to the key and the default client reads it:

```python
client = anthropic.Anthropic()

organization = client.organization.retrieve()
print(f"name: {organization.name}")
```